Three months after adding automated review to his team's pull requests, an engineering manager at a video game studio has to tell his boss whether it is working. Impressions from developers are mixed, and he wants numbers.

Anthropic's AI-native SDLC playbook (August 21, 2026) gives measures for AI in the PR review loop. There are two leading indicators, the early signals. The first is time to first review, which the playbook says should fall to minutes. The second is the share of review comments resolved without a human touching the branch, with data stored directly on Git.

The lagging indicator, which shows the eventual outcome, compares defects and vulnerabilities caught before merge with those that escape to production. The playbook draws that comparison from two places: the PR history for what was caught and the incident tracker for what got through.